When a plugin entry in a Claude Code marketplace file points to its plugin with a relative path, that path isn't counted from the folder where the file sits. The file lives at `.claude-plugin/marketplace.json` in the marketplace's directory, but relative paths start one level higher, in the directory holding `.claude-plugin/`. Claude Code's term for that starting directory is the marketplace root.